Nobody at a fast-growing meal-kit company remembers what Claude has been given access to in Slack. A developer keeps a spreadsheet of it, always out of date, and wants to generate it from live data.

Claude working as a teammate in Slack is called Claude Tag. Its access comes packaged as a Claude Tag Bundle: a named set of access, such as connectors and repositories, that Claude can use in a Slack channel or workspace. The spreadsheet is really a list of Bundles.

The Claude Tag API supplies it. An Enterprise Admin API key with the `read:claude_tag` scope reads Bundles and Claude Tag's Slack settings, which is all a report needs. Changing Bundles or setting up channels takes the separate `write:claude_tag` scope, so a reporting key can omit it. Only the primary owner can select either scope.